"BEFORE generating Section 9, perform sample size calculation" is an instruction to Claude in Step 4 of the clinical-trial-protocol skill in Anthropic's anthropics/healthcare repository. The results go into Section 9.2 (Sample Size Determination). Claude collects statistical parameters from the user and passes them to a script; for a binary endpoint, the call to `scripts/sample_size_calculator.py` looks like this:

```bash
python scripts/sample_size_calculator.py \
  --type binary \
  --p1 [control proportion] \
  --p2 [treatment proportion] \
  --alpha [user provided or 0.05] \
  --power [user provided or 0.80] \
  --dropout [user provided or 0.15] \
  --design [superiority or noninferiority] \
  --output waypoints/02_sample_size_calculation.json
```